`#[tokio::main]` marks the entry point of the Claude API quickstart for the Anthropic Rust SDK. The function under it is declared `async fn main() -> anthropic::Result<()>`. That signature fits the SDK's Messages call, which is asynchronous and can fail, so it is written with `.await?`. The last line of the function body is `Ok(())`.

```rust
use anthropic::{
    Client,
    types::messages::{MessageCreateParams, MessageParam, Model},
};

#[tokio::main]
async fn main() -> anthropic::Result<()> {
    let client = Client::from_env()?;
    let params = MessageCreateParams::builder()
        .model(Model::ClaudeOpus5_6)
        .max_tokens(1000)
        .messages([MessageParam::user("Name three kinds of wind turbine.")])
        .build();
    let message = client.messages().create(params).await?;
    println!("{}", message.text());
    Ok(())
}
```